**We run self-hosted Claude Managed Agents on Docker Compose with `docker-compose.scale.yml`. When I restart only the old server after a database restore, does the load balancer need anything extra?**

Yes, you have to name it. The basic command in a restore starts only the server's service:

```bash
docker compose up --build -d cma-server
```

A stack that uses `docker-compose.scale.yml` needs `lb` appended so that the load balancer starts alongside the server:

```bash
docker compose up --build -d cma-server lb
```

Keep the service names in the command, since the sandboxes should stay down until you've corrected the restored records. If the old release is earlier than 0.16.0, substitute its earlier service and command names.